A litigator is preparing for a hearing on a dispute with a very large file. She remembers a document that discussed a late delivery, but she cannot recall whether it said "delay", "overdue" or something else. For another item she knows the exact phrase she wants.

LawY, a plugin in the Claude marketplace for working with LawY legal matters from Claude, addresses both cases. According to its listing, document content is indexed for keyword search and also for meaning-based search. Keyword search fits the item whose wording she knows, and meaning-based search fits the one where she remembers only the idea. The listing says this indexing helps users find relevant information and work more efficiently across large matters. The LawY MCP server's search tool is named search_granted_documents.